The pre-delivery gate of the `cease-desist` skill, in the ip-legal plugin of Anthropic's claude-for-legal repository, asks the user to confirm five things before a cease-and-desist letter leaves:

1. The rights are valid: registered (pulled from the register, not assumed) or solidly common law with evidence of acquired distinctiveness.
2. The claim is colorable, meaning a reasonable practitioner would make it on these facts.
3. The demand is proportionate.
4. Whoever has authority to start a fight has approved.
5. The counterparty diligence of Step 5.5, a review of the recipient, was presented and confirmed. This is required and not conditional.